**A retry wrapper the helpdesk bot may not need**

A developer adding Claude to an internal IT helpdesk bot uses the Anthropic Python SDK. Out of habit, she starts writing a decorator that catches rate-limit and server errors, sleeps, doubles the delay and tries again.

The SDK already does this work. The Anthropic SDKs automatically retry 429 and 5xx errors from the Claude API with exponential backoff, meaning the wait grows after each failed attempt. The default is `max_retries=2`. The 5xx range includes 500 `api_error` and 529 `overloaded_error`.

With the default in place, a brief rate-limit or overload error may be resolved before her code sees it. She can drop the decorator and write handling for errors that remain after the retries, such as showing the employee a message. A 429 from the monthly spend cap is among those, because its retries fail until access resumes.